**One tab for chats and agentic tasks**

Someone using Claude Desktop on a third-party platform (3P) may want a fast answer at one moment and a longer agentic job the next. Both happen in the same **Claude** tab, while Code remains its own separate part of the app. This arrangement is called Unified Claude, and current Claude Desktop versions enable it by default, so an administrator doesn't need to switch it on there.